**Session management with async tools**

Async-tools session management belongs to Claude Managed Agents, which is in beta under the header `managed-agents-2026-04-01`. It has two prerequisites: a session, and a client that answers the session's tool calls. With those in place, you can send a message, get a report, end work early, or reconnect while the agent's scripts and tool calls are open. A typical case is a deploy running for 10 minutes whose user asks about progress and then cancels.